AI Fluency for Scientists (beta) on Claude Academy sets three learning outcomes. By the end of the course, a learner can get help analyzing sensitive data without sharing that data. The learner can also ask for answers that are checkable because the code, assumptions and sources are shown. Finally, the learner can hand off an entire workflow and test whether the result deserves trust.